**When the element Claude wants to click can't be found**

Suppose Claude issues a `left_click` on `ref_3`, and your browser automation finds nothing under that element reference on the page now loaded. The reply should flag an error, echo the toolset name, and advise re-reading the page:

```json
{
  "type": "tool_result",
  "tool_use_id": "toolu_01D7FLrfh4GYq7yT1ULFeyMV",
  "toolset_name": "browser",
  "is_error": true,
  "content": "Error: ref_3 is stale or not found on the current page. Re-read the page to get fresh references."
}
```

That is the result shape for a stale or unknown element reference in the browser use tool, declared in the Claude API as `browser_toolset_20260801`.